Not every option for shortening a wait is in the hands of the developer of a Claude application. The platform the application runs on determines which options exist at all, and a framework underneath the code may already set many of them. Identifying what the application's code really controls comes before proposing changes. The Agent SDK and Managed Agents are two frameworks that set many of these options, known as latency levers, themselves.